"Reasons" is what the Security posture page in claude.ai calls comments on an accepted risk for an automatic control or an information-only control. They are visible to any member with **Can view** or **Can manage**, the custom role settings for the page. So are comments that other members saved and comments saved before the member got access. Role does not change which comments the page displays, so these members see every comment that an Owner sees.